After a laptop trial with hand-made certificates, a language-tutoring startup is moving its lessons MCP server connection to an automated install on a cloud VM. The developer expects to rewrite the proxy settings. With MCP tunnels on Claude Platform (research preview), almost nothing changes, since both Docker Compose install paths use nearly the same `config/mcp-proxy.yaml`.

This is the reference version for programmatic access:

```bash
cat > config/mcp-proxy.yaml <<EOF
listen_addr: ":8080"
log_level: info
shutdown_timeout: 30s
tunnel_domain: ${TUNNEL_DOMAIN}
tls:
  cert_file: /data/tls.crt
  key_file: /data/tls.key
routes:
  echo: http://hello-mcp:9000
EOF
```

Drop the `shutdown_timeout: 30s` line and the manual example is what remains. The listen address, log level, required `tunnel_domain`, both TLS paths and `routes` appear in each. `TUNNEL_DOMAIN` has to be exported before the command runs, and the sample `echo` route gives way to the startup's own.